Monday's change looked harmless: an escape-room company let its game-master agent receive operator notes mid-game. Turns began failing, the developer reverted the change within minutes, and yet several rooms stayed broken.

The change was `system_message_supported: true` in a model's `models.settings` entry on a self-hosted Claude Managed Agents server. That field lets sessions on the model accept `system.message` events. The company's inference provider refuses a message with the `system` role on that model. When that happens, every later turn fails in each session that received the event, even after the field is set to `false`. The broken rooms are the sessions that had already received a note.

The order of work that avoids this is to confirm first that the provider accepts a `system`-role message on that exact model, and to set the field to `true` only afterward.